Otter, the AI Meeting Assistant, lets individual users ask questions in natural language and surface insights from information-dense meetings. Anthropic's case study names product managers, researchers and consultants as examples and says Otter saves them significant time on information retrieval and meeting follow-up. Richard Tasker of Otter explained the effect of having meetings summarized and actions identified: "You don't have to have that next meeting to recap what you discussed last time."